# Timeline of a multi-agent session in Claude Managed Agents

This sequence follows one session in which a coordinator agent delegates to a roster of other agents.

**Session creation.** The developer passes `vault_ids`. Vault credentials are session-scoped and apply to all threads, whereas MCP servers belong to individual agents, so a credential is supplied for every MCP server that any agent uses.

**Delegation.** The coordinator hands out work, commonly to parallelize, to use a specialist or to escalate. Each delegate runs in its own session thread with isolated context. The threads share one sandbox, one filesystem and the vault credentials. Tools, MCP and context are not shared. Delegation goes to depth 1 only, the roster holds at most 20 unique agents, and the coordinator may call several copies of the same one.

**Watching progress.** The primary thread is the session-level stream. It gives a condensed view: subagents starting, subagents ending and blocking events. For detail, the developer lists the threads and streams one:

```
/v1/sessions/:id/threads/:tid/stream
```

**Stopping one thread.** Sending `user.interrupt` together with a `session_thread_id` interrupts that thread.

**Reaching the cap.** No more than 25 threads may be concurrent. Threads used to consult an advisor, the optional model that the primary thread asks for strategic guidance, are excluded from the count. Archiving a thread that is idle frees a slot for new work.

These behaviours are recorded in `cma-primitives.md`, the feature inventory in Anthropic's launch-your-agent repository.